An IT administrator at a design agency is asked to host a managed agent's tools on a shared office server. He assumes that setting a working folder fences the agent in and that its shell scripts will see the variables he exported.

The Anthropic Python SDK's standard agent toolset, run by the beta self-hosted worker `client.beta.environments.work.worker(...)`, differs on both points. The file tools are confined to the workdir, the working directory given to the worker. The `bash` tool is not: it runs unrestricted commands on the host. The worker should therefore run inside a container or another isolation boundary that he controls, not directly on the shared server.

As for variables, `bash` does not inherit the runner's `ANTHROPIC_*` variables. To set the environment that `bash` uses, he passes `AgentToolContext(env=...)`, the context class from `anthropic.lib.tools.agent_toolset`.